**A blanket "reply later" rule at a used-car marketplace**

Deepak wants one rule for his vehicle-history assistant: anything slow gets acknowledged now and finished afterward. The assistant uses his own tools, a server tool, and a dealer system reached through the MCP connector.

That rule is too broad for async tools on the Claude API, where a `"status": "running"` first result keeps a call open. Only a call to a custom tool that the request defines can be async, on a model that supports the feature. Anthropic-schema client tools such as bash are out, and so are tools that the request no longer defines. Five more kinds of call are excluded:

- calls to a server tool
- calls to an MCP connector tool, such as the dealer system
- calls to the wait tool, which Claude uses to wait for results
- calls that Claude's code made through programmatic tool calling
- calls whose result has `tool_reference` blocks